A media analytics company runs a research agent through its AWS setup. The developer preparing the monthly report expects to reconcile separate dollar amounts for text processed and time spent, and finds the usage expressed in an unfamiliar unit.

Claude Managed Agents has two billing dimensions, tokens and session runtime. On Claude Platform on AWS, the charges for both are converted to Claude Consumption Units at the standard rate. That conversion explains the unit in her report.

The same unit appears on one more platform: Claude Models on Google Cloud (Anthropic managed) bills usage in Claude Consumption Units too.

She should keep Claude Platform on AWS distinct from Amazon Bedrock when she labels the report. On Amazon Bedrock, AWS bills Claude Managed Agents usage, and Anthropic's listed rates for the product don't apply.